Before an annual review, an associate advisor has to explain to a retired couple why their account swings more than they expected. He knows what they hold but cannot yet say which parts cause the movement.

The BlackRock Advisor Center connector for Claude covers both halves of that job, according to its marketplace listing. It can analyze a portfolio across asset allocation, exposures, expenses, risk factors, and concentration. It can also show what drives risk across holdings, asset classes, sectors, and factors.

He can begin with the suggested prompt "Review this client portfolio and tell me what stands out," then narrow it with "What's driving the risk in this portfolio, and which holdings contribute most?" The connector provides portfolio insights and analytics. It does not recommend or place trades, and the associate brings the couple's context himself.